An admin is tidying up Claude's Slack access and decides to allow every host her teams mention: a public exchange-rate API, a paid analytics service with a key, and a cloud service already reached through a federated connection.

Only the first belongs in a Claude Tag domain entry. A domain entry allows a hostname and attaches no credential, so it is meant for hosts called without a key, such as a public API. The analytics service needs a credential and therefore belongs in a connector, which attaches that credential to requests matching its allowed websites.

The third host should be left out altogether. A domain entry can take priority over a federated connection, and the entry can then make Claude's requests go out with no token. If she already added it, the entry's menu under the bundle's **What's in it** has **Remove**.